**Code review: collecting Message Batch output in Ruby**

A pull request adds a step that reads a finished Claude API Message Batch (a set of message requests processed together) with the Ruby SDK. Here `documents` is the application's list of inputs, in submission order:

```ruby
client.messages.batches.results_streaming(batch_id).each_with_index do |entry, i|
  text = entry.result.message.content.filter_map { |block| block.text if block.type == :text }.join
  summaries[documents[i]] = text
end
```

**Comment 1: pairing by position.** Results come back in any order, so index `i` may belong to a different document. Key the output by `entry.custom_id`, the label given to each request at creation.

**Comment 2: every entry is treated as a success.** A result's `type` can be `:succeeded`, `:errored`, `:canceled` or `:expired`. Branch on it with `case` and read the message only in the `:succeeded` branch.

**Comment 3: success is assumed to mean complete.** The `:succeeded` type also covers replies that were refused or cut off. Record `result.message.stop_reason` so that later code can tell these apart.

**What stays:** the text extraction is right. It keeps the blocks whose type is `:text` and joins their text.

Revised version:

```ruby
client.messages.batches.results_streaming(batch_id).each do |entry|
  result = entry.result
  case result.type
  when :succeeded
    text = result.message.content.filter_map { |block| block.text if block.type == :text }.join
    summaries[entry.custom_id] = { text: text, stop_reason: result.message.stop_reason }
  else
    puts "[#{entry.custom_id}] #{result.type}"
  end
end
```